Only one arrangement, self-hosted Managed Agents under Legacy ZDR, escapes the rule that memory curation from past sessions is ineligible for zero data retention (ZDR). Keep in mind too that a session in Claude Managed Agents holds state, so its transcript remains until the developer removes it. The feature these terms describe is Dreams, in which Claude rebuilds an agent's memory store; it is a research preview on the Claude API.